**Briefing: Millennium's digital risk analyst, announced August 6, 2026**

*What was announced.* On August 6, 2026, Anthropic said it was working with Millennium to co-develop a digital risk analyst built with Claude. Anthropic described Millennium as one of the world's largest alternative investment management firms.

*What the tool is meant to be.* Anthropic called the digital risk analyst an AI teammate. It is meant to work alongside Millennium's risk managers and under their supervision. Its two stated jobs are to surface new risk insights and to form opinions on risk exposure across asset classes.

*What powers it.* The analyst draws on two inputs: Millennium's proprietary data and Claude. It is designed to tackle critical risk workflows.

*Who is building it.* As of August 2026, Millennium's own risk experts were building the analyst in Millennium's AI lab. Anthropic's research team and applied AI team were working alongside them there.

*How it fits with earlier use.* The project was not Millennium's first use of Anthropic's products. The firm adopted Claude and Claude Code early, and by August 2026 both were used broadly across it, from trading desks and engineering to core business functions. The digital risk analyst extends that use to a specific group of employees: it helps risk managers expedite and enrich their analysis of risk positions.